**A Claude Managed Agents turn errored mid-sentence. Should I add a timeout so the preview text eventually gets closed?**

The stream already gives you a signal for this: `span.model_request_end`. With event deltas, the beta live preview in Claude Managed Agents, a preview normally finishes when the buffered `agent.message` with the matching `id` arrives. If the turn errors or is interrupted, that buffered event might never be delivered, and code that waits only for it can wait indefinitely. `span.model_request_end` still arrives in those cases. When you receive it, close any preview that its buffered event hasn't reconciled, because no more deltas are coming for it. Handle both events in your loop, so that either one can end a preview.